# Code review: adding an output schema to a Ruby MCP forecast tool

**Change under review.** A `GetForecast` class, a subclass of `MCP::Tool` in the Ruby SDK for the Model Context Protocol (MCP), returns structured forecast data but declares only its inputs.

**Comment 1: declare the result.** Clients have no statement of what data to expect. Add the class-level `output_schema(...)` declaration next to `input_schema(...)`. The syntax will be familiar, since both take JSON Schema-style `properties:` and `required:`. The example weather server uses this one:

```ruby
output_schema(
  type: "object",
  properties: {
    latitude: { type: "number", description: "Latitude the forecast is for" },
    longitude: { type: "number", description: "Longitude the forecast is for" },
    periods: {
      type: "array",
      description: "The forecast periods, soonest first",
      items: {
        type: "object",
        properties: {
          name: { type: "string" },
          temperature: { type: "integer" },
          temperature_unit: { type: "string" },
          wind_speed: { type: "string" },
          wind_direction: { type: "string" },
          detailed_forecast: { type: "string" }
        },
        required: ["name", "temperature", "temperature_unit", "wind_speed", "wind_direction", "detailed_forecast"]
      }
    }
  },
  required: ["latitude", "longitude", "periods"]
)
```

**Comment 2: keep the descriptions.** Each `description` explains a field to whoever reads the schema. The type `array` says nothing about ordering, while "The forecast periods, soonest first" does.

**Comment 3: check the types.** Within a period, `temperature` is an integer and the other five fields are strings, `wind_speed` included. All six are required, as are the three top-level properties.

**Comment 4: match the keys.** The National Weather Service names its fields `temperatureUnit`, `windSpeed`, `windDirection` and `detailedForecast`. Map them to the schema's names, for example `temperature_unit: period["temperatureUnit"]`, because a tool with an output schema must return conforming structured content.